**Deploying MCP tunnel images built for a forward proxy**

An engineer who has built MCP tunnel images for a forward proxy must direct the Claude Enterprise Docker Compose deployment to each image built. Every host needs a sign-in to the registry that holds them, and each reference is written as `<repository>@<digest>`. The edit happens in the deployment directory's `.env` file, where a custom `tunnel-client` image goes in `TUNNEL_CLIENT_IMAGE` and a custom `tunnel-gateway` image goes in `PROXY_IMAGE`.